Between two class periods, a middle school science teacher has about four minutes to start a lesson request. He wonders how many back-and-forth exchanges stand between him and finished materials.

Under Anthropic's `k12-lesson-plan-creation` skill, the usual answer is one. The skill has Claude bundle its clarifying questions with the draft offer, which is the question of whether to build the full packet or show a quick draft first. They go out together as a single structured-question round. The offer is a separate question and is not counted against the limit of 2 clarifying questions, so the teacher could see up to three questions in that round.

If his request leaves nothing to clarify, the offer is asked by itself. The skill allows a second round under one condition only: his answers still don't say what the lesson teaches.